How many reuses does it take before caching a prompt on the Claude API pays off? One read is enough if the content was stored for 5 minutes, and two reads are needed if it was stored for an hour. The difference comes from what storing costs: 1.25 times the base input price for the shorter duration and 2 times for the longer one. These charges are the 5-minute and 1-hour cache writes of prompt caching, the feature that reuses previously processed prompt content across calls.